Following a colleague's TypeScript snippet, a Go developer at a concert-ticketing company looks for methods named `Create` and `Retrieve` to save and load the box-office agent's notes. The Go SDK names those two differently.

These notes are memories in a Claude Managed Agents memory store (beta), which persists across sessions. The create, update and retrieve calls by language are:

- Python and Ruby: `client.beta.memory_stores.memories.create()`, `.update()`, `.retrieve()`
- TypeScript: `client.beta.memoryStores.memories.create()`, `.update()`, `.retrieve()`
- Go: `client.Beta.MemoryStores.Memories.New()`, `.Update()`, `.Get()`
- C#: `client.Beta.MemoryStores.Memories.Create()`, `.Update()`, `.Retrieve()`

Go and C# share the prefix `client.Beta.MemoryStores.Memories` and the name `Update()`, but Go creates with `New()` and fetches with `Get()`. In both languages the fields are capitalized, as in `Path` and `Content`. Whatever the language, create does not overwrite an existing memory, so edits use update.